**What MCP URL should the Managed Agents operator list for our Keycloak realm?**

*I administer Keycloak and a colleague operates our self-hosted Claude Managed Agents deployment. She asked which URL to list for my realm. Can she use a parent path that several servers sit under?*

She shouldn't. When you brief the deployment's operator, have her list only the full URL of the one MCP server that the realm serves, and no other server may sit under that URL's path.

This matches the realm's design. Keycloak doesn't check `resource` in the workload authorization grants that the deployment signs, so each realm is created for one deployment's agents and one MCP server with one tenant. Any other MCP server needs its own realm.